How does a forecast get from operating profit to the cash that is actually discounted? Amara, a finance student working through her first valuation, wanted the formulas spelled out. The dcf-model skill in Anthropic's anthropics/financial-services repository shows Claude this pattern:

```csv
Item,Formula,Reference
D&A,=E29*$E$21,$E$21 = consolidation column for D&A %
CapEx,=E29*$E$22,$E$22 = consolidation column for CapEx %
Δ NWC,=(E29-D29)*$E$23,$E$23 = consolidation column for NWC %
Unlevered FCF,=E57+E58-E60-E62,E57=NOPAT E58=D&A E60=CapEx E62=Δ NWC
```

Depreciation and amortization (D&A) and capital expenditure (CapEx) are revenue times a percentage. The change in net working capital (NWC) is the change in revenue times the NWC percentage. Unlevered free cash flow is net operating profit after tax (NOPAT) plus D&A, minus CapEx and Δ NWC. Each percentage sits in a consolidation column, where an INDEX formula pulls it from the selected scenario block. Before writing these formulas, Claude is told to confirm the scenario block row locations and set up those columns.